**Briefing: checking plugin marketplaces and telemetry destinations in the Claude API**

Three `POST` endpoints under `/v1/organizations` in the Claude API exist to check something, and each one leaves the thing it checks unsaved or unchanged.

**Plugin marketplaces.** A plugin marketplace is where Plugins live. Two endpoints report whether a marketplace would synchronize into claude.ai, and neither connects nor stores it. They differ in where the marketplace comes from:

- Validate Plugin Marketplace Repository, `POST /v1/organizations/plugin_marketplaces/validate_repository`, checks a marketplace held in a public GitHub repository.
- Validate Plugin Marketplace Archive, `POST /v1/organizations/plugin_marketplaces/validate_archive`, checks a marketplace uploaded as a `.zip` of the marketplace directory.

**Telemetry destinations.** A telemetry destination is an OpenTelemetry destination registered for the organization. Test a Telemetry Destination checks one of them:

```
POST /v1/organizations/telemetry_destinations/{destination_id}/test
```

This call does send data. A single test span named `anthropic.test` goes to the destination with its registered headers, in one attempt without retries, and the API reports the destination's answer. The destination's configuration, `state` and `delivery_health` stay the same afterward. Being disabled does not prevent a destination from being tested.

**Pacing.** Tests of one telemetry destination should be spaced 10 seconds apart. A request that arrives sooner may receive status 429.